**Resuming subagents and picking their models in Claude Code**

On October 27, 2025, Claude Code gave Claude two new decisions about its subagents: whether to resume one, and which model a subagent uses, chosen dynamically. Both abilities shipped in version 2.0.28. Plan mode also changed in that version by gaining a new subagent of its own, which was named the Plan subagent.